A DevOps engineer has been asked to build a recurring job that gathers maintainers' corrections from an issue tracker and puts them in front of an agent. She wants a concrete sequence of steps that someone has already run.

Warp's improver skill for issue triage gives one. An improver skill is the observer that refines another agent's instruction file from human feedback, and this one runs in Oz, Warp's agent orchestration platform, as a scheduled "update triage" agent. In the demonstration published on claude.com on August 26, 2026, the agent first authenticated to GitHub. It then ran a Python script bundled with the skill to pull recent issues carrying feedback, summarized them into a JSON file, and read that file back into context. Bundling the script meant the agent didn't have to write fresh code on every run.